Owen is studying for an electrician's exam and keeps a sticky note reading "review progress," which he ignores. He wants Claude to come back to the goal with him.

The "Goals" part of Claude's monthly recap does this on Pro, Max, and Ultra plans. Owen types a goal, and Claude sets up a scheduled check-in on it with him. A Free plan includes the recap but not Goals, and Team and Enterprise plans have no recap.

If he wants to think through his habits first, the recap on iOS and Android has "A moment to reflect," which offers three questions. Selecting one opens a new chat with that question. On his phone, Owen taps the menu button at the top left, taps his picture or initials, then taps "Reflect." Memory must be on for the recap to appear.